The term *plugin version* has a precise meaning in the Plugins API, which is available only to Claude Enterprise organizations: it is the frozen set of files that one upload to a plugin delivered. Once stored, that snapshot is immutable. In JSON it identifies itself with three fields:

```json
{
  "type": "plugin_version",
  "id": "pluginver_01Jd5sK2nQ8wE4rT6yU1iO3p",
  "plugin_id": "plugin_01Hq3vX8kZcN2mB7pR4tY9wL"
}
```

The `id` always begins with `pluginver_`, and `plugin_id` points to the plugin that the snapshot belongs to.